**A customer lost their link and Anthropic sent no message**

Several developer-side actions disconnect a customer silently. Deleting the app drops all of its connections together. Taking the approving test user off the app's **Test users** list ends that connection, and so does presenting a refresh token again more than 30 seconds after it was first used. A Console unlink by an Admin of the app's own organization is equally silent. Anthropic emails the customer about none of these four endings in Linked billing, the Claude Platform beta feature that charges an app's Claude API usage to a customer's organization.